The bigger the change to the Model Context Protocol (MCP) registry's specifications, the more sign-off it needs. A breaking or fundamental spec change goes through working group consensus, then Core Maintainer approval and wider review; an additive one needs consensus and then Core Maintainer approval. In-scope technical design needs only the group's consensus, while widening the scope itself depends on the Core Maintainers approving it. These are the decision rights of the MCP Registry Working Group.